Neighboring businesses keep asking a print shop owner to show them how she uses Claude. She is thinking about offering classes and wonders whether other owners have made that move.

They have, according to Lina Ochman, Anthropic's Head of U.S. SMB. In her September 2026 article on the Claude SMB Tour, Anthropic's series of free, hands-on workshops for small business owners, she wrote that roughly one in five attendees was already a consultant or educator teaching other small businesses. Several owners had become one since attending. One teacher she named was Pat Miller, who runs the solopreneur group Small Business Owners Community and teaches Claude to other solo founders. Ochman's view is that small business owners want to learn from their peers, and that another owner using AI on similar challenges is the most effective teacher.